"Check the file we discussed earlier" means nothing to an agent that never saw the discussion. A workable brief names the input and output paths, for example a results file under `/mnt/session/outputs/`, states limits such as leaving non-test code unedited, and describes how findings should be reported. This much detail is needed in Claude Managed Agents multiagent sessions (beta) because subagents, the agents a coordinator delegates to, see none of the coordinator's conversation.